**Q: Where does effort go on a Claude Managed Agents agent? I can't find a field for it next to `name` and `system`.**

It goes inside `model`. That required field accepts a Claude model ID in two forms: a bare string like `"claude-opus-5-6"`, or an object shaped `{id, speed?, effort?, inference_geo?}`, where the question marks mean optional. Switch to the object form when you need one of those settings:

```json
{
  "name": "Code reviewer",
  "model": {"id": "claude-opus-5-6", "effort": "high"}
}
```

`effort` takes `low`, `medium`, `high`, `xhigh` or `max`. `speed` turns on fast mode for a model that has it, as in `{"id": "claude-opus-5-5", "speed": "fast"}`. `inference_geo` pins the serving geography to `"us"` or `"global"` and returns a 400 on models without pinning support. A per-session `model` override replaces this whole object, so the agent's `effort` isn't carried over.